A user who scrolls back up a long Claude conversation may find an older MCP App widget interactive again, even though a newer copy of it exists. This can happen because Claude is able to unload copies that sit far outside the visible area, and an unloaded copy takes no part in deciding which one is newest. The limit belongs to the supersession election, whose reach is the set of loaded widget copies.